A building-maintenance agent on Claude Haiku 5.5 pulls in large sensor logs, growing its prompt by up to 10,000 tokens between requests. The developer already uses compaction at a token threshold on the Messages API and left the setting untouched, yet long runs are still expensive.

The `trigger` that sets the threshold defaults to 150,000. With Claude Haiku 5.5, a prompt past 100,000 tokens makes every token of the request cost 5 times as much, output included, so the default lets the conversation enter that range before it is compacted.

Set `trigger` a little below 100,000 minus the prompt's largest growth between requests. Here the subtraction gives 90,000, so the value goes a little under that. In Anthropic's test with 10,000-token turns, a trigger of 90,000 cost 70% less per request than the default. An agent with larger jumps needs a correspondingly lower `trigger`.